**ZDR status of Claude structured outputs**

For zero data retention (ZDR), structured outputs, the feature that makes Claude's response follow a JSON schema, are rated "qualified". The rating breaks down into three points. Prompts and Claude's outputs are not stored. The JSON schema is the sole item cached, for up to 24 hours counted from its most recent use. Covered Models are subject to restrictions.